The `plugin.json` manifest of enterprise-devops, the made-up Claude Code plugin in the plugin-structure skill's advanced example (plugin-dev plugin, anthropics/claude-plugins-official), carries eight metadata fields: `name`, `version`, `description`, `author`, `homepage`, `repository`, `license` and `keywords`. Two of them are objects and `keywords` is an array. An excerpt shows the object shapes:

```json
"name": "enterprise-devops",
"version": "2.3.1",
"author": {
  "name": "DevOps Platform Team",
  "email": "devops-platform@company.com",
  "url": "https://company.com/teams/devops"
},
"repository": {
  "type": "git",
  "url": "https://github.com/company/devops-plugin.git"
},
"license": "Apache-2.0"
```